**Q: How satisfied is Salesforce with the automated review design in Enterprise Frontier Safeguards? Any reservations?**

Salesforce's Meir Amiel was positive but qualified his praise. Amiel, the company's President and Chief Trust and Infrastructure Officer, discussed automated review in Claude's Enterprise Frontier Safeguards in an interview Anthropic published on December 18, 2026. He described the review as designed to be machine-only and ephemeral, and called it "meaningful progress toward the kind of architecture enterprises need: advancing safety while preserving customer privacy and control." His reservation followed directly: "There's still more work to do to meet the full trust expectations of some organizations, but this is an important step forward."